**What Claude consults when writing a mod in Claude Code**

Ask Claude for a mod in Claude Code and it can pull in a reference for mod writing on its own. To load that same reference yourself, run `/plugin-authoring`, available from Claude Code v2.1.287. The skill behind this command ships in a built-in plugin. Anyone who doesn't want it can switch that plugin off through `/plugin`, the command that manages plugins.